**I've run lifecycle email at a SaaS company for years. My assumption is that Poptin's Email Marketing Skills - Automations.app plugin is strictly for online stores and stops at the emails themselves. Is that accurate?**

No, on both counts. The Email Marketing Skills - Automations.app plugin in the Claude marketplace plans A/B tests, meaning comparisons of two versions, for SaaS as well as ecommerce. Its scope also reaches the step before any email is sent, because it designs lead capture popups and signup forms, the places where visitors join a list. A SaaS team can therefore use it to design a signup form or popup and to plan A/B tests, as an ecommerce team can.